**`client.Beta.Bedrock.Sessions.Threads.Events.List`**

`client.Beta.Bedrock.Sessions.Threads.Events.List` lists the events of one thread within a session. It is a beta method of the Anthropic Go SDK that takes the context, a `threadID` string and `anthropic.BetaBedrockSessionThreadEventListParams`, then calls GET /v1/sessions/{session_id}/threads/{thread_id}/events. The response is `*pagination.PageCursor[anthropic.BetaManagedAgentsBedrockSessionEventUnion]`. The only other method on the thread events resource is `StreamEvents`, and there is no `Send`.

```go
client.Beta.Bedrock.Sessions.Threads.Events.List(ctx context.Context, threadID string, params anthropic.BetaBedrockSessionThreadEventListParams) (*pagination.PageCursor[anthropic.BetaManagedAgentsBedrockSessionEventUnion], error)
```